A payroll system rollout at a regional hotel group may slip by a few weeks. Fatima, who leads it, is tempted to leave that out of her update until she is sure, because she doesn't want to alarm the executives.

The status-report skill in the Operations plugin, from Anthropic's anthropics/knowledge-work-plugins repository, advises the opposite. Its tip is to be honest about risks, on the grounds that "Surfacing issues early builds trust. Surprises erode it." The skill's template gives Fatima a place to do this: the Risks and Issues table, where the possible slip is listed with its impact, the mitigation under way and its owner. The Overall Status line also has a yellow At Risk option between On Track and Off Track. She generates the report with `/status-report`.